Setting up a daily, weekly or monthly gap-fill rule in TRES Finance takes six required arguments: `name` and `assetId` as `String!`, `internalAccountId` as `Int!`, `interval` as the `Interval!` enum (`DAILY`, `WEEKLY`, `MONTHLY`), and `startDate` and `endDate` as `Date!`. The response carries `success`, `message` and `ruleId`. The mutation is `createReconciliationGapFillRule`, and the TRES Finance plugin's tres-recon-gaps skill converts the wallet's ID to an integer to satisfy the `Int!` type:

```js
parseInt(belongsTo.id)
```